Fetching the transcript of a Claude session that ran on a user's machine also delivers the session's metadata. For Claude Enterprise organizations, the Compliance API's local session messages endpoint puts the messages in `data`, a paginated array of `compliance_local_session_message` records, and the pagination cursor in `next_page`. The metadata fields `id`, `organization_uuid`, `workspace_id`, `user`, `product_surface`, `created_at`, `updated_at` and `tags` sit in an object of `type` `compliance_local_session`, which is the `session` envelope.